**Performance and complexity ratings in the Zoom plugin's Windows UI guide**

The UI Integration Guide for Zoom Video SDK Windows, part of the Zoom plugin in anthropics/knowledge-work-plugins, rates its three UI approaches on performance and complexity. On performance it gives Win32 "Best", WinForms "Good", and WPF "Good (extra conversion)". On complexity it marks both Win32 and WinForms as "Medium" and WPF as "Higher". These ratings are the guide's own labels, given in its quick comparison table.